# Questions from a platform team about `runc` in self-hosted Claude Managed Agents

**How does a company get self-hosted Claude Managed Agents in the first place?**
It contacts its Anthropic account team and requests access.

**What normally stands between an agent's commands and a Kubernetes node?**
A sandboxed runtime does. On Kubernetes, self-hosted Claude Managed Agents uses gVisor or Kata to keep the commands that agents run apart from the node's kernel. Anthropic recommends running one of the two.

**Our nodes support neither gVisor nor Kata. Are we blocked?**
No. For nodes that can run neither runtime, sandboxes can run as ordinary containers under `runc`, which is the standard container runtime.

**What do we give up with `runc`?**
You lose the separation from the kernel. Agents' commands use the same kernel as the node, and a flaw in that kernel can hand an agent control of the node together with every pod on it.

**Can we do this on any cluster?**
Google Kubernetes Engine (GKE) is excluded. The cluster must be outside GKE and must meet the product's requirements for other clusters, with the sandboxed runtime as the one exception. The nodes that host sandboxes must host nothing else.

**If we adopt gVisor or Kata later, do existing sessions switch over?**
They don't. Sessions from before the move keep running under `runc`. The way to end them is to archive them, and archiving deletes their `/workspace` volumes, so copy out any files that you need before you archive.